**The Security posture endpoint reports an attestation my SIEM has no matching event for. From what point do I re-read the Compliance API Activity Feed, and when does the clock start?**

That mismatch is row 10 of the daily check's decision table, and the starting point depends on your store. If you hold activities for that control, read again from the newest one. If you hold none, read from the attestation's `attested_at`, inclusive. You then wait 15 days before storing and flagging a placeholder, the stand-in record for the missing activity. Those days count from `attested_at`, not from the run that noticed the gap. On your first run for the organization, store the placeholder at once, with no review.